When the `ant` CLI polls a self-hosted Claude Managed Agents environment and hands each work item to your script, getting the per-session secret into the container is left to you. Parse the work-item JSON arriving on standard input and pull out `secret`:

```bash
jq -r '.secret // empty'
```

Inject the result as `ANTHROPIC_WORK_SECRET` solely into the sandbox serving the session it belongs to, and never log it. This manual step is needed because `ant beta:worker poll --on-work` leaves that variable unset for the spawned script.